**`BetaCompactionCapability`**

`BetaCompactionCapability` is an object in the Claude platform's beta Models API that gives compaction capability details. It reports whether a model accepts the top-level `compaction` request parameter, with one entry per supported `compaction.type` value. Two fields are defined: `summarize`, a `BetaCapabilitySupport` object (a single `supported` boolean) saying whether the summarize compaction type is supported, and an overall `supported` boolean.

```json
{
  "summarize": {"supported": true},
  "supported": true
}
```